Self-hosted Claude Managed Agents is available by request, and the request goes to your Anthropic account team. If your Claude Console organization has already been granted access, sign in to the Claude Console at https://platform.claude.com and switch to that organization. Once access is in place, you run your own server, which can, for example, relay Git traffic for agent sessions.